# Design note: tuning `clear_tool_uses_20250919`

**Scope.** This note covers settings for tool-result clearing in the Claude API (beta `context-management-2025-06-27`), the server-side edit that replaces older tool results with placeholders.

**What there is to tune.** Compaction, which summarizes the conversation, and the memory tool both involve prompts. Clearing involves none, so all tuning happens in four settings: the numeric `trigger`, `keep` and `clear_at_least`, and the list-based `exclude_tools`, which exempts specific tools from clearing.

**`trigger` and `keep`.** No single pair of values suits every agent. The choice rests on the size of the tool results, how often the agent returns to them, and how cheap it is to fetch them again. Changing the pair moves the agent between depending on its own notes and re-calling tools. The plan is to test a few configurations against the agent's real workload before settling on one.

**`clear_at_least` and the prompt cache.** Each time clearing fires, cached prompt prefixes become invalid and the request pays cache write costs. Later requests can then reuse the new cached prefix. Setting `clear_at_least` guarantees a minimum number of tokens cleared per firing, which keeps the saving large enough to justify the invalidation. A floor of 10,000 input tokens is written like this in Python:

```python
"clear_at_least": {"type": "input_tokens", "value": 10_000}
```

**If compaction is added.** Values chosen for clearing alone should be revisited. In the Claude Cookbook's context engineering example (published March 20, 2026), the clearing-only run used a 30K trigger with `keep=4`, while the run that also used compaction and memory raised the trigger and set `keep=6`, so that clearing and compaction split the work between them.